Three teaching assistants run a programming course that uses Lua, and each has a different Linux machine: Dele has Ubuntu, Sofia has Arch Linux, and Jun has Fedora. They are writing one setup handout and need the right install line for each system.

The README of lua-lsp, the Lua language server plugin for Claude Code in Anthropic's anthropics/claude-plugins-official repository, gives a command for all three:

```bash
# Ubuntu/Debian (via snap)
sudo snap install lua-language-server --classic

# Arch Linux
sudo pacman -S lua-language-server

# Fedora
sudo dnf install lua-language-server
```

Every command runs with `sudo` and installs a package named `lua-language-server`. Dele's line goes through snap, ends with the `--classic` flag, and also applies to Debian. Sofia uses `pacman -S`, and Jun uses `dnf install`.